**Q: When I take the commerce-agents storefront-mcp-server to production, my reading is that I don't strictly need a separate vault credential for every customer session. True?**

True. The storefront-mcp-server README in anthropics/commerce-agents says to put the server behind HTTPS with a credential registered in a Managed Agents vault, and it gives two ways to arrange that. The first is one vault credential per customer session. The second is a service credential combined with a signed customer claim, which your gateway verifies on each request. Under either option, a production server derives the customer from the authenticated request, and a user id is never passed as a tool argument.